**I started a Claude Managed Agents session without any spending limit. I figured I could attach one later with an update call. Can I?**

You can't. A session budget, the hard spend cap in Managed Agents (beta `managed-agents-2026-04-01`), is create-only: it can be added only in the `POST /v1/sessions` request that creates the session. Updates through `POST /v1/sessions/$SESSION_ID` can change or remove a cap that already exists, but they don't introduce one. For a capped run, create a new session with the budget in its body:

```json
{
  "agent": { "type": "agent", "id": "agent_abc123" },
  "environment_id": "env_abc123",
  "async_tools": { "type": "enabled" },
  "budget": {
    "type": "limit",
    "max_list_cost": { "amount": "2500", "currency": "USD" }
  }
}
```

The value `"2500"` is in cents and means $25.00.